**Code review: keeping tools quiet during a preserved-thinking replay**

*Context.* This Python helper prepares captured Claude API request bodies for replay against Claude Fable 5.1. The aim is to test preserved thinking, the check that each thinking block's earlier `system`, `tools` and messages are unchanged.

```python
def prepare(body):
    body.pop("tools", None)  # stop tool calls during replay
    return body
```

*Review: changes requested.*

The concern behind this line is partly right. The application's own tools will not execute in a replay, because their results are already recorded in the captured messages. Server-side tools are different: web search, code execution and MCP connectors listed in the request run again on the API side whenever the model calls them.

Deleting `tools` is the wrong remedy, though. The tool set is one of the things that the check compares. Once a tool is removed, every request registers as a `tool_set_changed` break, and the breaks caused by the application can no longer be told apart from the one that this helper introduced.

Please leave the tool definitions exactly as captured and set `tool_choice` to `none`. That field lies outside the compared prefix, so changing it causes no mismatch, and it prevents calls to server-side tools and the application's tools alike. The probe `drop_block_probe.py` applies this setting to every request that declares tools.

A second gap is that the helper keeps the captured `max_tokens`. Replays on `/v1/messages` are billed requests, and the preserved-thinking result is settled ahead of the first output token, so a long answer adds nothing to the test. The probe's default cap is 16:

```python
def prepare(body):
    body["max_tokens"] = 16
    return body  # tools untouched; also set tool_choice to none
```